**Role definitions via the Compliance API: which scope, which fields?**

Use `read:compliance_org_data` on your Compliance Access Key. That scope covers List Compliance Roles, which pages through the roles defined on one organization, and Get Compliance Role, which fetches a single role by ID. Records carry fields such as `id` (prefixed `rbac_role_`), `name`, `description`, `created_at` and `updated_at`. Paging on the list uses the same `limit` and `page` parameters as the organization users endpoint: while `has_more` is `true`, pass `next_page` back unchanged as `page`.

```bash
curl --fail-with-body -sS \
  "https://api.anthropic.com/v1/compliance/organizations/91012d09-e48b-438e-a489-1bebfd8fa6f9/roles" \
  -H "x-api-key: $ANTHROPIC_COMPLIANCE_ACCESS_KEY" \
  -H "anthropic-version: 2026-10-21"
```